In a command-line time tracker, the login code takes the first token-looking string from the response and files the user's hours under it. That string is labeled `Bearer` and expires after an hour, and the developer can't work out who it belongs to.

The code grabbed the wrong field. When signing in with Claude, a Beta Service on Claude Platform, the token response includes an `access_token` with `token_type` `Bearer` and `expires_in` `3600`, which is 1 hour. Sign-in doesn't use it. The person's details are carried in the ID token, and `id_token` is the only response field that identifies the person.

The `id_token` field comes back only when `scope` includes `openid`, so the authorization request needs a scope such as `openid email`. The tracker should then validate the `id_token` and read the person's identity from its claims.